**"Workspace isn't approved to use External Storage." Whose move is it, ours or Anthropic's?**

*That message came back with a 400 when I attached our bucket through the Admin API.*

Possibly yours first. The message belongs to the `grant_required` error code in Enterprise Frontier Safeguards (EFS, in beta), and it means Anthropic's approval for customer-owned storage doesn't cover that workspace. Start by confirming that an Organization Admin has accepted the EFS and Enterprise Data Controls terms. After that, ask your Anthropic account team to have the workspace approved, and send the attach request again.

Expect a possible lag. A fresh approval can take a short while to reach the API, so an immediate request may still return `grant_required`. Resend it, and go back to the account team if the error keeps coming.